While reviewing a teammate's pull request, Kwame sees a helper that fetches what a role is allowed to do in their Claude Enterprise organization. It sets a header with a date in it, and he wonders what the date is and whether the line is required.

That line is the version header of the Claude API. In the example request for List RBAC Role Permissions, an endpoint of the RBAC Roles API that only Claude Enterprise organizations can use, it reads `anthropic-version: 2026-10-21`:

```bash
curl https://api.anthropic.com/v1/organizations/rbac_roles/$RBAC_ROLE_ID/permissions \
    -H 'anthropic-version: 2026-10-21' \
    -H "Authorization: Bearer $ANTHROPIC_API_KEY"
```

The `anthropic-version` header is an optional string for this endpoint. Kwame can therefore approve the helper knowing that the header isn't mandatory and that `2026-10-21` matches the value in the example call.